A new hire using Claude Code has two questions: what Claude concluded about a failing build earlier in the session, and whether another package in the repository has the same bug. She isn't sure how to ask either one.

Three options differ in what they start from:

* **`/btw`** asks a side question. It sees the full conversation, or the subagent transcript she has open, but has no tools.
* **A subagent** has tools and starts from the prompt it receives.
* **A fork** starts from a copy of the conversation.

Her first question is about what Claude already knows from this session, so `/btw` fits:

```
/btw what did you conclude about the failing build?
```

The second requires finding out something new, which is work for a subagent. In a local session, pressing `f` on the `/btw` answer forks it into a subagent with full tool access.